A Zoom meeting bot that mutes itself, keeps its video off, answers chat commands, tracks attendees and captures the meeting needs several feature controllers from the Windows Meeting SDK. Real bots typically work this way, according to the partner-built Zoom plugin published in the anthropics/knowledge-work-plugins repository. Each controller comes from the same `IMeetingService` pointer, `meetingService`, through a call of this form:

```cpp
// Pattern: meetingService->Get[Feature]Controller()
```

The plugin's architecture guide gathers the audio, video, chat, participants and recording controllers in a single example function named `SetupAdvancedBot()`.